Team lead Ibrahim keeps reminding developers in chat which reasoning level to use on the payments repository. He would prefer to write it down once in configuration.

Claude Code settings have two keys for effort, the level that trades token spend against capability. `modelSettings` holds a per-model level. `effortLevel` is the default for models without one and accepts `low`, `medium`, `high`, or `xhigh`. In project settings:

```json
{
  "effortLevel": "high"
}
```

Neither key accepts `max`; keeping it across sessions takes `CLAUDE_CODE_EFFORT_LEVEL=max` in the environment. Ultracode, the setting that has Claude orchestrate dynamic workflows, uses its own `ultracode` key.

Location matters. In the user settings file, Claude Code ignores a top-level `effortLevel` for Opus 5.5, Sonnet 5.5, Haiku 5.5, Fable 5.2, and newer models, so Ibrahim should use project, local, or managed settings, or `--settings`.